Amazon Bedrock, covering both `bedrock-mantle` and `bedrock-runtime`, is a partner-operated platform for Claude, and so is Claude Models on Google Cloud (Google managed). Each sets its own retirement schedule. As a result, a Claude model's lifecycle status and its dates on these platforms can differ from those on the Claude API, and each platform's own model table is the place to check them.